**Troubleshooting a recurring Google Drive cleanup in Claude in Chrome**

**The scheduled cleanup did not run.**
A scheduled Claude in Chrome workflow is set up as a scheduled task in Claude Desktop. It works only while your computer is awake and both Claude Desktop and Chrome are open. Check those three conditions first. Then confirm that the task is set to require your computer, and that its prompt includes a line asking Claude to use Claude in Chrome. When the task runs, Claude notifies you if there is something to review.

**Claude acted in my Drive without asking.**
The chat was probably in Auto mode, where new chats often start and where Claude may act without asking. Change the mode to "Manual", shown as "Manually approve" in some menus.

**I approved once, and Claude took several steps.**
This can happen even in Manual mode. Choosing "Allow once" instead of allowing the whole site gives you more control, but one approval can still cover several steps.

**My options read "Ask before acting" and "Act without asking".**
You have the classic side panel. For work such as deleting files, pick "Ask before acting", and read the plan that Claude shows before approving it.

**I keep retyping my organization prompt.**
Ask Claude to save the prompt as a skill, a saved prompt that you can call up again, under a name like drive-organize. Include your preferred folder names and file categories. Next time, type "/" and select it. In the classic side panel, click the shortcut icon below your prompt to save it as a shortcut instead.